**Does Anthropic argue that law firms should be adopting AI now instead of treating it as a novelty?**

Yes, with the qualifier that adoption be thoughtful. Anthropic's guide "Claude for the legal industry" argues that AI "has matured from a curiosity into a practical tool" that can help with three demands on the profession: more complex matters, clients who expect faster turnaround, and hiring that has become harder than it used to be. From there the guide makes a claim about timing: "Firms and legal departments that adopt it thoughtfully now will be better positioned for what comes next." This is Anthropic's argument, and it is addressed both to law firms and to legal departments.